A contractor's visit-tracking endpoint keeps rejecting records that arrive without a patient reference or a time span. He made both mandatory because they seemed essential to a visit, and now the client says that the records are valid.

The client is right, according to the fhir-developer-skill in Anthropic's anthropics/healthcare repository. Its rule for FHIR validation, which it marks as critical, rests on cardinality, the minimum and maximum number of times a field may appear: "Only validate fields with cardinality starting with "1" as required." Fields marked `1..1` or `1..*` are required. Fields marked `0..1` or `0..*` are optional.

The skill names this exact error as a common mistake: making `subject` or `period` required on Encounter. Both are 0..1. The contractor should remove those two checks and require only `status` and `class` on Encounter.